**Q: I always trim my prompts to one line so Claude doesn't get bogged down. Should I be leaving the background out?**

Put it back in. A prompt for Claude should contain as much context as possible, so cutting the background removes something that belongs there. Suppose you type "Write a welcome message." You know who the message is for, but the prompt doesn't say. A fuller version would explain that the message greets new volunteers at a community garden, that it goes out the week before their first shift, and that it should mention what to bring.

Keep the request itself simple and clear, then add the surrounding details. Claude works best with clear and specific instructions, and context helps make an instruction specific.